**Getting a fresh environment ready**

Fatima, a data analyst, wants to try keeping long Claude chats coherent by summarizing them in the background, and she is starting from an empty Python 3.11 environment with only her Anthropic API key. She needs to know what to install and how to connect.

The Claude Cookbook recipe "Session memory compaction" (January 2026) installs two packages, the Anthropic Python SDK and `python-dotenv`:

```
pip install -U anthropic python-dotenv
```

In a notebook, the same command is written `%pip install -U anthropic python-dotenv`. The setup code then calls `load_dotenv()`, creates the client and fixes the model:

```python
import anthropic
from anthropic.types import MessageParam, TextBlockParam
from dotenv import load_dotenv

load_dotenv()
client = anthropic.Anthropic()
MODEL = "claude-sonnet-4-6"
```

The recipe's model is `claude-sonnet-4-6`, and the imported `MessageParam` and `TextBlockParam` types are used by its caching helper.